On a Monday morning, a support engineer gets a ticket from a customer whose employees cannot sign in with their company accounts. He needs to find the customer's record, see how its login is set up, and check which organizations one affected person belongs to.

The WorkOS connector for Claude covers each of these steps in a WorkOS workspace. He can ask Claude to look up the organization, check its SSO (single sign-on) connection, and audit the user's memberships. If the trail leads further, he can ask Claude to inspect the Directory Sync (SCIM) setup or review roles and permissions. The connector is not limited to reading: it can make changes across 300+ operations spanning the WorkOS platform, within what his own role is allowed to do. He phrases every request in plain language.